A proved result is copied to its own file, and the user is told, at the moment a judge moves on from a proved goal to a more significant one. Both actions fall to the orchestrator, the Claude session that runs the protocol, under the instructions of the siege skill in the math-proof plugin. The copy goes into the run directory, DIR, under the name `result-so-far.md`.